`organization_id` and `rbac_group_id` each carry a precondition in Claude's Usage and Cost Analytics API (beta). The `organization_id` dimension and its `organization_ids` filter (`organization_ids[]` in curl, `organizationIds` in Java, `organizationIDs` in PHP, `OrganizationIds` in C#, `OrganizationIDs` in Go) work only with a parent organization's key. `rbac_group_id` works only when teams are available to the organization. If the precondition fails, the response is an error rather than rows with `null` values.